**Devices feature of the Expo connector**

Devices is one of the key features of the Expo connector on the Claude marketplace. It starts iOS simulators and Android emulators, after which the agent can tap, type, scroll and take screenshots in order to check an app. The connector lists five automation tools:

- `automation_find_view`
- `automation_scroll`
- `automation_take_screenshot`
- `automation_tap`
- `automation_type`